`allow` and `deny` are the `action` values for two kinds of Claude Tag domain entry in the Activity Feed's proxy rule events, `ccr_agent_proxy_rule_created` and `ccr_agent_proxy_rule_updated`. An allow entry is reported as `allow`, matching its name. A block entry is reported as `deny`, and "block" isn't among the field's values. A third value, `require_approval`, covers entries that require approval. The Claude Tag API is a beta feature that only Claude Enterprise organizations can use.